You might run a gateway that carries other businesses' traffic to the Claude API, resell Claude, or operate a router, and wonder whether per-customer attribution concerns you. It does. The test is whether you offer Claude in a product or service to people outside your company, and those three kinds of business meet it. The Claude Platform feature for them is the user profile, which stands for one end customer, whether that is a single person or a whole company.